Anyone who wants a security topic discussed at the monthly call of the MCP (Model Context Protocol) Security Interest Group can put it on the agenda themselves. The facilitators invite topics ahead of every call by posting a call for agenda, and people add their items to it. All of this happens on Discord, in the `#security-ig` channel.